**Once we roll out our EDR sensor for Claude Cowork, every Cowork task is monitored, cloud ones included. Right?**

No. The endpoint detection and response (EDR) integration for Claude Cowork, in beta for Team and Enterprise plans, reaches only the local virtual machine (VM) that Claude Desktop runs on the user's computer. Some Cowork tasks run in the cloud instead, in a VM that Anthropic hosts on its own servers, and you can't install your sensor there. Activity in the local VM will report to your security console, while Cowork sessions in the cloud fall outside the integration.